**"Keep each tool output small": placement and scope**

"Keep each tool output small" opens a system prompt passage that curbs over-reading. Claude Opus 5.6 can, on some tasks with search or document tools, read more than Claude Opus 5.5 and sometimes more than necessary. If that happens in non-coding work, place the passage at the start of the system prompt:

```text
Keep each tool output small. Use narrow search terms and print only the few lines or the one section you need. Widen only if the first look misses. The reader sees only your final answer, not your research, so anything you found and left out is lost to them.
```

It isn't recommended for coding.